# Briefing: what to assemble for a patent claim chart

**Subject:** Inputs for patent mode of `/claim-chart`, a skill in the litigation-legal plugin of Anthropic's claude-for-legal repository

**Documents.** The skill directs Claude to load the patent, the asserted claims and the specification, along with the prosecution history if it is available. It also calls for any Markman order, meaning the order construing the claims, or stipulated constructions.

**The target.** What the claims are compared with follows from the sub-mode. With `--infringement` the target is accused-product material, and the chart supports PLR 3-1 infringement contentions, IPR/PGR response exhibits and complaint exhibits (PLR stands for Patent Local Rule). With `--invalidity` the target is a prior art reference, and the chart supports PLR 3-3 invalidity contentions, IPR/PGR petition exhibits and §102/§103 defenses. With `--review`, Claude audits a chart that someone else produced.

**Intake answers.** Three items are specific to patent mode. The first is the patent number with the asserted claims, sorted into independent and dependent; Claude is told not to chart unasserted claims unless asked. The second is the priority date, which establishes the §102 bar and the effective filing date for the AIA or pre-AIA regime. The third is the set of existing constructions, which includes those proposed in briefing as well as those ordered or stipulated.

**A point to check in the claim text.** For an infringement chart, look at each claim's transitional phrase, because the skill says it affects whether additional unrecited elements defeat infringement. "Comprising" is open, "consisting of" is closed, and "consisting essentially of" is semi-open.